The Scheduled deployments page of the Claude Managed Agents docs uses a weekly compliance scan as its running example, according to the example bank of the launch-your-agent skill. The scan runs in the America/New_York time zone on this cron schedule:

```
0 20 * * 5
```

The example bank adds that the launch post names two other intended uses for scheduled deployments, a nightly data sync and a daily digest.